A backend engineer at a travel startup is writing the code that receives web-browsing actions from Claude and sends each one to the right handler. She needs to know how a browsing call can be recognized and which field says what to do.

In the Claude API beta Messages reference, calls from the browser toolset arrive as `tool_use` blocks with a shared shape. Each has `type: "tool_use"`, an `id` string matching `^[a-zA-Z0-9_-]+$`, an `input` object with the action's arguments, a `name` for the action, and `toolset_name: "browser"`. Action names include `file_upload`, `find`, `form_input` and `get_page_text`.

```json
{
  "type": "tool_use",
  "id": "call_01",
  "input": { "query": "search bar" },
  "name": "find",
  "toolset_name": "browser"
}
```

Her router can check `toolset_name` for `"browser"`, branch on `name`, and hand `input` to the matching handler.